**Does the Claude Rust SDK only talk to the first-party API with an API key?**

No, it's broader on both counts. The Rust SDK, launched in public beta on December 16, 2026, supports three ways to authenticate: an API key, Workload Identity Federation, or an `ant` CLI profile.

Besides the Claude API, it works with these platforms:

- Amazon Bedrock
- Claude Platform on AWS
- Claude Models on Google Cloud (Anthropic managed)
- Claude Models on Google Cloud (Google managed)
- Microsoft Foundry

A Rust application that reaches Claude through any of those platforms can use the same crate, installed with `cargo add anthropic`. Keep in mind that minor releases can include breaking changes until the SDK reaches version 1.0.